**Q: After a restart, how does a Ruby service pick up a mid-run Claude Managed Agents session without gaps or double-printed events?**

A: Do three things in this order. Open the stream so that live events buffer, page through the history and collect event IDs in a `Set`, then tail the stream and skip IDs already collected.

```ruby
require "set"

stream = client.beta.sessions.events.stream_events(session.id)

seen_event_ids = Set.new
client.beta.sessions.events.list(session.id).auto_paging_each { |past| seen_event_ids << past.id }

stream.each do |event|
  next if seen_event_ids.include?(event.id)
  seen_event_ids << event.id
  # handle the event
end
```

Deduplication doesn't settle pending approvals. Paused tool calls still need a `user.tool_confirmation`, and that includes any `ask` in the history with neither a confirmation nor a result. The live loop would skip such an event as already seen, so look for it while reading the history. Deny when the run is unattended.